**We want a person to say yes or no before our Managed Agents agent runs certain tools. Once a call needs approval, how does our app deliver the decision, and does it only work for built-in tools?**

Your app sends a `user.tool_confirmation` event. In the Claude Managed Agents beta, this user event either approves or denies a tool call, and it comes into play when a permission policy requires confirmation for that call.

It is not restricted to the built-in tools. The same event type handles all three kinds of call: agent tools (prebuilt ones such as bash and file operations), MCP server tools, and your own custom tools. Approval and denial both go through `user.tool_confirmation`.